Crunchbase MCP, available in the Claude marketplace, takes questions about companies and private markets in plain English, and using it requires no code or technical training. Crunchbase says it figures out the filters, fields and connections that the person asking might not have known to request, then returns a complete, sourced answer. The company contrasts this with competing tools, claiming that "Most other MCP servers only offer raw search and list data."